After a dependency bump, an engineer building a spreadsheet assistant finds that an import no longer compiles. Her editor offers a class with the same name from another package, but it represents something different.

Version 2.59.0 (2026-08-27) of the Anthropic Java SDK reassigned the name `BetaSkill`. The beta Messages class `com.anthropic.models.beta.messages.BetaSkill`, the container skill reference with `skillId()`, `type()` and `version()`, was renamed `BetaContainerSkill`. The name `BetaSkill` moved to the Skill object, `com.anthropic.models.beta.skills.BetaSkill`, which the beta Skills service returns from `create`, `retrieve` and `list`. That class replaced `SkillCreateResponse`, `SkillRetrieveResponse` and `SkillListResponse`.

She should therefore decline the editor's suggestion wherever her code handles a container skill reference and write `BetaContainerSkill` there. Where her code held one of the three old response classes from `client.beta().skills()`, the new `BetaSkill` is the right type.